**Q: Our latest plugin upload is broken. My plan is to roll back via the Claude API, then upload a fix, which should go live automatically as usual. Sound right?**

The rollback works, but the fix will not go live by itself. Update Plugin, in the beta Organization endpoints, changes which stored version of an organization-owned Plugin is served to members, for example an earlier one:

```
POST /v1/organizations/plugins/{plugin_id}
```

Making this change pins the served version. Once pinned, later uploads through the API are stored but no longer change what members are served. Pinning cannot currently be undone, either via the API or in claude.ai. To serve your fix after a rollback, you would upload it and then call Update Plugin again to select that stored version.